The `computer_20251124` tool, the earlier beta form of computer use on the Claude API, is declared with a name and the display size in pixels (the dimensions below are sample values):

```json
{
  "type": "computer_20251124",
  "name": "computer",
  "display_width_px": 1024,
  "display_height_px": 768
}
```

The request also needs the beta `computer-use-2025-11-24`. Your code finds the desktop action that Claude wants in `input.action`. This form continues to work, but only on the models and platforms that offer it.